`RevealAccountComplianceReviewCases` authorizes two routes of the Safety Cases API on Claude Platform on AWS: `GET /v1/compliance/review/cases` and `GET /v1/compliance/review/cases/{id}`. Teams use this API to review messages that automated safety monitoring has flagged. Three further IAM actions cover one route each:

| Action | Route |
| --- | --- |
| `RevealAccountComplianceReviewNotices` | `GET /v1/compliance/review/notices` |
| `RevealAccountComplianceReviewItem` | `GET /v1/compliance/review/items/{id}` |
| `RespondToAccountComplianceReviewCase` | `POST /v1/compliance/review/cases/{id}/respond` |